How long should the write-up be after auditing an eval for a Claude API application? If nothing is wrong, it can simply say that things are fine, with no invented worries added. If there are findings, it keeps to the few that affect the decision at hand, since cataloguing every gap from an ideal eval hides them. These limits correspond to two reporting rules: don't manufacture concerns, and don't be preachy or exhaustive.